Internal dependencies prevent the Zoom SDK from supporting one iOS build option that appears in discussions of app size. That option, however, is no longer something Apple demands, as of Xcode 15+. The option is Bitcode, and both points, the lack of support and the dropped requirement, are stated in the SDK Size Optimization guide of the Zoom plugin in Anthropic's `knowledge-work-plugins` repository.